Setup of the second install, in a certificate option change on a Claude Enterprise MCP tunnel, follows the Helm or Docker Compose setup from start to end as another install of an existing tunnel. Use the new certificate option, plus any replica count chosen to stay within three tunnel clients (pods and hosts). Moving added hosts and removing the first install wait until the second install passes the setup page's tool call test, except where the first install was already removed early.